When the job is writing the actual copy, such as a press release, a landing page, an email newsletter, a case study, a blog post, or social media content, Claude's Marketing plugin has a command built for it. The command formats each draft for its channel and adds search engine optimization (SEO) recommendations. Its name is /draft-content, and it sits alongside /campaign-plan, which generates campaign briefs.